**Q: How big did Claude Sonnet 4's context window get in August 2025?**

A: It reached up to 1 million tokens. On August 12, 2025, Anthropic announced that Claude Sonnet 4 supported up to 1 million tokens of context on the Anthropic API, which was a 5x increase over the model's previous context window. The context window is the amount of material, measured in tokens, that the model can work with in a single request. Anthropic said the larger window let developers process entire codebases, synthesize extensive document sets, and build agents that maintain coherence across hundreds of tool calls. The long context support launched as a public beta.